# Where a Claude Tag routine lives, and what follows from it

In Claude Tag, a routine is standing work that Claude performs in Slack without a fresh request each time. The conversation in which a routine is created determines what it can reach, where it reports and how long it lasts.

**Access comes from the channel.** A scheduled job has the channel's connections, exactly as a request typed into that channel would. GitHub follows the same rule: when a job touches a repository on github.com, it relies on the GitHub connection that an admin already set up for interactive work.

**Channel routines outlast their creator.** Suppose the engineer who scheduled a weekly digest moves to another team and exits the channel. The digest continues to run. It also continues if that engineer is removed from the Claude organization or if their Slack account is deactivated. Ending it takes a deliberate step, and anyone who remains in the channel can disable it.

**One-to-one DM routines are personal.** A routine that someone creates in a direct message between themselves and Claude is tied to that person's account. Removing the person from the Claude organization turns it off.

**Group DM routines report in place.** Output from a routine created in a group DM appears in that group DM and nowhere else.

These rules guide placement. A report that a team needs regardless of staffing changes belongs in a channel. A job set up in a one-to-one DM suits work that is meant for one person and can end with their membership.